`top_k`, `top_p`, and `temperature` were removed from the Messages API for all models when Claude API version `2026-10-21` was released. The rule has no model-specific exception. With `anthropic-version: 2026-10-21` on the request, one of the three parameters is enough to produce a 400 error, regardless of which Claude model the request names. The fix is to leave all three out of the request body.